Priya maintains a release-notes agent built with the Claude Agent SDK, the Python and TypeScript package that embeds Claude Code's agent loop in an application. Her monthly bill keeps growing, and her workaround so far has been adding "don't overthink this" to every prompt.

The SDK has a dedicated setting for this, the `effort` option. It governs how much reasoning Claude applies, exchanging latency and token cost for reasoning depth inside each response. A lower level spends fewer tokens per turn (one pass through the agent loop) and therefore costs less, while a higher level buys deeper reasoning with more time and more tokens.

Priya sets `effort` as a field on `ClaudeAgentOptions` in Python or `Options` in TypeScript, choosing for example `"low"` or `"medium"`. She first needs to confirm that her model accepts it, because not all models support the effort parameter.